The `/explore-data` skill in Anthropic's data plugin (anthropics/knowledge-work-plugins) flags several data quality problems besides null rates. Low-cardinality surprises are columns that should have many distinct values but don't, such as a "user_id" with only 50. High-cardinality surprises are columns that should be categorical but have too many. It also flags duplicates in a natural key, extremely skewed numeric distributions that could affect averages, and encoding issues like mixed case, trailing whitespace or inconsistent formats. Suspicious values include negative amounts where only positive are expected, future dates in historical data, and placeholders such as "N/A", "TBD", "test" or "999999".